**Switching the Claude Science sandbox off and back on**

To let code on a machine connected by remote control (not SSH) run unsandboxed, begin by ending the connection: Ctrl+C in its terminal, or `~/.local/bin/claude remote-control --only-plugins claude-science --stop` if it runs in the background. Next come `~/.local/bin/claude update` and this command:

```bash
~/.local/bin/claude remote-control --only-plugins claude-science --dangerously-skip-sandbox
```

Its warning matters, since code gains every ability you have on that machine. Use the same Claude account, then start a new chat and pick the machine through **Add compute**. A Team or Enterprise Owner may have blocked this. To sandbox again, follow the same sequence minus `--dangerously-skip-sandbox`; earlier code may still be running.